**Partway through a tool call, my MCP server realizes it needs the user's GitHub username. Can it ask instead of finishing?**

Yes. Under Model Context Protocol (MCP) version 2026-07-28, a server MAY answer `tools/call` with an `InputRequiredResult`, which signals that more input is needed before the call can complete. This follows the multi round-trip requests mechanism. A sample `result`:

```json
{
  "resultType": "input_required",
  "inputRequests": {
    "github_login": {
      "method": "elicitation/create",
      "params": {
        "mode": "form",
        "message": "Please provide your GitHub username",
        "requestedSchema": {
          "type": "object",
          "properties": {
            "name": { "type": "string" }
          },
          "required": ["name"]
        }
      }
    }
  },
  "requestState": "eyJsb2NhdGlvbiI6Ik5ldyBZb3JrIn0..."
}
```

The `inputRequests` object is keyed by name, `github_login` here. The client later retries the call, supplying its answers in `inputResponses` and including the `requestState` string.